An aquarium shop's water-chemistry advisor ran without trouble until a developer pointed it at a Claude 4.7 model. Now every question about pH or salinity fails with a 400 error, even though the prompt hasn't changed. Each Messages API request still carries this setting:

```python
thinking={"type": "enabled", "budget_tokens": 6000}
```

That setting turns on extended thinking, a deprecated legacy feature in which the developer gives Claude a token budget for reasoning before it answers. Claude 4.7 and later models do not support it. They reject any request that uses `thinking.type: "enabled"` with `budget_tokens`, so the 400 error is the expected result and retrying won't help.

The recommended alternative is adaptive thinking. The developer removes `budget_tokens`, changes the type to `"adaptive"`, and picks an effort level.